**If I bump a Claude conversation up to the 1-hour cache, do I keep getting misses on every later turn?**

Only the switch itself misses. In Anthropic's October 21, 2026 tests on the Messages API (Claude Fable 5.1, Claude Opus 5.5, Claude Sonnet 5.5 and Claude Haiku 5.5), the first 1-hour request that added a turn to a conversation cached at 5 minutes rewrote the prompt at the 1-hour price. The 1-hour request that came next read everything from the prompt cache in all 36 trials, so the rewrite is a single charge.

One part can escape even that rewrite: when the system prompt had been cached at 1 hour since the conversation's first request, it was still read, 12 times out of 12.